**Q: I'm wiring Claude into my Swift app through Apple's `LanguageModelSession`. Do all failures come back as Apple's error type, or is there something Claude-specific to watch for?**

There is a Claude-specific type as well. Claude for Foundation Models, the beta Swift package `ClaudeForFoundationModels` that makes Claude a server-side model in Apple's Foundation Models framework, surfaces any provider error that has no matching Foundation Models `LanguageModelError` as a `ClaudeError`.

You can pattern-match its cases in `catch` clauses and send the user down a product flow suited to each one:

```swift
do {
  let response = try await session.respond(to: prompt)
  print(response.content)
} catch ClaudeError.missingCredential {
  // Prompt for an API key.
} catch {
  // Foundation Models errors and transport errors.
}
```

The package targets the OS 27 betas, and its APIs may change before general availability.